`/ip-legal:invention-intake`, a skill in the ip-legal plugin of Anthropic's claude-for-legal repository, rates four kinds of invention as high detectability (✓), meaning a competitor's infringement could be spotted. They are a consumer product where the invention is visible in the product, a published API, SDK or protocol visible in network traffic or integration docs, a reverse-engineerable physical mechanism in a distributed product, and compiled code with distinctive signatures in a distributed binary.